To route a Zoom Video SDK question, first find out whether the developer works on Web, React Native, Flutter or Linux, and whether the interface uses the UI Toolkit or a Custom UI. Also ask what the product is, such as an audio-only room, a recording, a screen share, a group session or a 1:1 call. These ask-first questions come from "Forum-Derived Top Questions (Video SDK)", a reference in the partner-built Zoom plugin for Claude in the knowledge-work-plugins GitHub repository.